**Anatomy of a plugin security sweep**

Security teams in a Claude Enterprise organization can use the Plugins API to find plugins that deserve a closer look. The job runs nightly in four stages.

**List.** Request `GET /v1/organizations/plugins?limit=100` and keep paging until `next_page` is `null`. Each entry carries the two fields the next stage reads.

**Flag.** The first field, `reach`, summarizes how far a version extends on members' machines and beyond. The basic test flags `remote`, which covers plugins declaring an MCP server or a CLI. A tighter policy flags everything that is not `contained`, which adds `privileged`, `null` (unclassified), and values introduced later. Either way the test reads a stored value, and for an older version that value can understate the real reach.

The second field, `content_scan`, holds the scan result. Flag an `assessment` of `warn`, `fail`, or `unknown`. Omitting `warn` is a larger concession than it appears: a failed scan that someone allowed in claude.ai can be reported as `warn`, so omitting it accepts all of those. Also flag a `status` of `errored`, which comes with no `assessment`. When its `reason` is `null`, it stays so while the compliance configuration that prevented the scan is in place, and the plugin is flagged on every run.

**Download.** Fetch the served archive from `GET /v1/organizations/plugins/{plugin_id}/versions/{served_version_id}/content`. Both fields above describe only the served version, so when `latest_version_id` and `served_version_id` differ, list the versions and also download each unserved one that meets a test, substituting its ID.

**Withdraw.** If members should lose the plugin during review, there are two options: a reversible one for organization-owned plugins, and a permanent one.